Conference organisers testing a speaker-coordination agent remark that every action in their external calendar service waits for a click, although nobody configured it that way. The developer wonders whether to remove the clicks.

The calendar is reached through an MCP server, and in Claude Managed Agents an `mcp_toolset` (the grant of access to a connected server's tools) has `always_ask` as its default permission policy. Each call therefore waits for a `user.tool_confirmation` event from the application.

Setting `{"type": "auto"}` as the toolset's `permission_policy` would cut the number of approvals, because the server would evaluate each call and run it, deny it or pause. The cost is that calls to a third-party service can then run with no one reviewing them. The developer should leave the default in place unless the organisers actually ask for fewer approvals, and explain that trade to them if they do.